Three analysts join a finance team next week. Their manager has been emailing newcomers a list of the team's separate playbooks, and something always gets missed. The jobs involved don't form a sequence; they simply come up again and again.

Claude Cowork plugins, which are packaged sets of skills, come in two shapes. One bundles the sequential steps of a single process. The other, which fits here, bundles a team's most-used skills for recurring jobs, where the skills don't depend on each other.

Her finance plugin can hold separate skills for variance analysis, financial modeling, investment-memo drafting and quarterly reports. These are just the skills the team reaches for most. Each new analyst then installs one thing and has the team's whole toolkit.